Debugging an agent that edits documentation, Amara wants to know what the process inside each Modal container does from start to finish. She uses the Modal demo from anthropics/claude-quickstarts.

That process is `sandbox_runner.py`, which calls `client.beta.environments.work.worker(...).handle_item()`. The call builds the per-session tool context and downloads the agent's skills into `/workspace/skills/<name>/`. In the demo's default setup that download fails, because the skills API accepts only the environment key, which stays out of the Sandbox. It then runs a `SessionToolRunner`, which handles heartbeat, reconcile, the event stream, dispatch of the `bash`, `read`, `write`, `edit`, `glob` and `grep` tools, and result posting. On exit it force-stops the work item, the claimed unit of queued work. The repository's Daytona demo uses an identical copy of this file.